**HTTPS cloning of a private Claude Code marketplace**

HTTPS is one way Claude Code clones a private plugin marketplace, a plugin catalog in a repository that requires credentials. Your git credential helpers apply, so access set up with `gh auth login`, the macOS Keychain, or `git-credential-store` works. Git's own prompts and askpass programs are turned off, and that includes a program named in `GIT_ASKPASS`. As a result, when git would have to ask for a credential, the clone fails without a prompt.